The result "can't compare — actual" on an account's beneficiary means that no system reported one, which is different from the account having no beneficiary. To keep those cases apart, an unreported beneficiary is passed along as missing rather than as "none". A genuine gap requires evidence: a system that does report beneficiaries must show none on file before a flag is raised. These rules govern how the estate-and-tax-brief skill in Anthropic's Claude for Financial Advisors plugin feeds its titling-compare subagent.